**Where in the response JSON does the cache miss diagnosis live? Inside `usage`?**

Beside it. With cache diagnostics on the Claude API, `diagnostics` is a top-level field of the message, a sibling of `usage`. Here is a response diagnosing a miss:

```json
{
  "id": "msg_01Xyz...",
  "type": "message",
  "role": "assistant",
  "content": [{ "type": "text", "text": "..." }],
  "usage": {
    "input_tokens": 42,
    "cache_read_input_tokens": 0,
    "cache_creation_input_tokens": 41850,
    "output_tokens": 210
  },
  "diagnostics": {
    "cache_miss_reason": {
      "type": "system_changed",
      "cache_missed_input_tokens": 41850
    }
  }
}
```

The `usage` object shows that no tokens were read from the prompt cache, with 41850 under `cache_creation_input_tokens` and 42 under `input_tokens`. The `diagnostics` object supplies the explanation: `system_changed` says the `system` parameter differed from the previous request, and an estimated 41850 input tokens fell after that divergence.